Whether a service is `healthy`, `degraded` or `down` is recorded in its `status` field in the freeform breakout of Anthropic's Agent SDK workshop. The same record names the service and lists its dependencies, its current alerts and its last deploy:

```json
[{"name": "...", "status": "healthy|degraded|down", "dependencies": ["..."], "current_alerts": ["..."], "last_deploy": "..."}]
```

A real entry uses just one of the three status values. Records of this kind make up `services.json`, a file of the `ops` tool category.